**Our long-running Ruby worker for Claude Managed Agents authenticates through an `ant auth login` profile. I assume the SDK refreshes that sign-in in the background, right?**

No, that assumption is wrong through at least version 2.22.0 of the `anthropic` gem. In those versions the Ruby client never renews an `ant auth login` sign-in. Reading the profile and renewing it are separate matters: `Anthropic::Client.new` with no arguments can use the profile that the `ant` CLI's login created, but it does nothing to extend that sign-in.

The wording "at least" matters, because 2.22.0 is not a promise that the next version behaves differently. The same no-argument constructor can also take its credentials from the `ANTHROPIC_API_KEY` or `ANTHROPIC_AUTH_TOKEN` environment variable, so the profile is not your worker's only option.